`pluginTrustMessage`, the managed Claude Code setting that carries an organization's own text for the plugin trust warning, appears in a second place on v2.1.339 or later. Besides the `/plugin` details pane, the text is shown to users who type `/plugin install` with either `name@marketplace` or a git address. In that case the timing is after the fact: the organization's text is displayed once the install has succeeded.